**When Claude Fable 5 hits a classifier refusal, is showing my user an error the only choice I have?**

There is another option. The `fallbacks` parameter lets you handle a classifier refusal, meaning a refusal that comes from a classifier, by retrying the request on another Claude model. With Claude Fable 5 (`claude-fable-5` on the Claude API), that gives the request a second attempt on a different model.

Two details define its scope: the situation it addresses is a classifier refusal, and the retry goes to another Claude model. Anthropic's "Refusals and fallback" guide covers how to handle these refusals and use the parameter.